**I've written plenty of SSE parsers. Can I treat the Claude API stream as plain `data:` lines and ignore event names?**

That describes the format before `2023-06-01`. Claude API version `2023-06-01` changed streaming server-sent events (SSE) so that all events are named events rather than data-only events. A data-only event carries just a payload, while a named event also has a name identifying its type, so your parser should read the names.

The same version removed the `data: [DONE]` event as unnecessary. A parser that uses that line as its stop signal is waiting for something the `2023-06-01` format does not send.

Leave room for unfamiliar names as well: Anthropic may add new streaming event types within a single API version.